Bristol Myers Squibb (BMS), one of the world's largest pharmaceutical companies, started using Claude in 2023. Anthropic's customer case study on the company gives two reasons why BMS picked Anthropic's models at that point: their large context windows and their high-quality reasoning. This first use came before May 2026, when BMS selected Claude Enterprise as its company-wide AI platform.